"Offer zero data retention with Enterprise Frontier Safeguards to your eligible customers" is the title of a Claude changelog entry that Anthropic dated December 17, 2026. The entry carries the Beta label. Its department is listed as Security and its account type as API. It announces that companies building products on Claude can offer their eligible customers zero data retention with Enterprise Frontier Safeguards.